**A hung job after Claude has stopped talking**

Suppose a backup tool usually finishes in a few minutes, but one run never returns, and Claude has already ended its turn with a `stop_reason` of `end_turn`. An application using async tools on the Claude API waits at this stage for a running call to produce a result, so it needs a cutoff. The cutoff has to exceed the duration of the slowest tool. Once that time is up, the remaining calls are ended. Choosing this waiting limit is the application's job.